When a support platform such as Zendesk sets off your routing code by delivering a webhook event, the sequence has three steps: the event reaches your routing service, the service uses Claude to determine the ticket's intent, and the service routes the ticket. Because the ticketing system pushes the event to you, this way of integrating Claude ticket routing is known as the push-based approach.